**Three places for usage examples in a Claude Code slash command: a comparison**

The documentation-patterns.md reference, part of the command-development skill in the plugin-dev plugin of Anthropic's claude-plugins-official repository, shows usage examples in three templates for slash command files. They differ in position and in what each example contains.

| Pattern | Where the examples sit | What they contain |
|---|---|---|
| Built-in help | In the help branch, after USAGE and SUBCOMMANDS | Bare invocations such as `/command init my-project` |
| Embedded examples | In the command file, ahead of the implementation | Basic Usage, Advanced Usage and numbered Use Cases |
| Example-driven documentation | First, after a brief "What This Does" statement | Input, Command and Output |

Built-in help keeps examples short. Its frontmatter, the YAML block at the top of the file, declares `argument-hint: [subcommand] [args]`; the help text lists each subcommand with a one-line description and refers users to `/command [subcommand] --help` for detail.

Embedded examples add explanation. The template's Basic Usage is `/feature analyze src/`. Advanced Usage adds `--detailed` and lists what the option provides: feature breakdown by file, usage patterns and optimization suggestions. Each Use Case pairs one invocation with a one-line explanation, as `/feature analyze src/components` is paired with "Focus analysis on components directory only."

Example-driven documentation shows results. In the template, the input `data.json` holds `{"name": "test", "value": 42}`, the command is `/transform data.json yaml`, and the output `data.yaml` is:

```yaml
name: test
value: 42
```

A further example uses option flags, `/transform data.json yaml --pretty --sort-keys`, and states its result as formatted YAML with sorted keys. Only after these does the command handle the user's own arguments, `$1` as the file and `$2` as the format.